**Settings > Admin API keys** in the Claude for Government tenant admin portal is where a tenant usage key (beta) is created, once the **Tenant usage keys** setting is on. Under **This key can read**, the administrator selects **Usage and cost reports**, then enters a name and clicks **Create key**. The portal shows the full key only once, so it has to be copied and stored somewhere safe before clicking **Done**.